A general counsel is asked by a board member why the company said nothing on a proposed rule last quarter, and he cannot tell whether anyone chose silence or the date simply went by. The `comments` skill in the regulatory-legal plugin of Anthropic's claude-for-legal repository is built around this problem. Its stated purpose begins with the point that NPRMs, notices of proposed rulemaking, have deadlines. Whether to file a comment is an attorney's call. The risk the skill targets is a deadline that disappears with no logged decision. For that reason it does two things: it surfaces open comment periods, and it records decisions. He can run `/regulatory-legal:comments` to see which periods are still undecided and which carry a recorded decision and rationale.